Claude Sonnet 4 carries a listed Message Batches API price of $1.50 / MTok for input and $7.50 / MTok for output, and Claude Sonnet 4.5 carries the same one. MTok is a million tokens, and the Message Batches API is Claude's asynchronous bulk request feature. Both models are retired, each with a different exception. Sonnet 4 is exempt on Claude Models on Google Cloud (Google managed), and Sonnet 4.5 is exempt on Amazon Bedrock (bedrock-runtime).